**Q: Once I have a Zoom Phone fax log ID, what can I do with it? I'd like to change its read status and fetch the actual document.**

Both are possible. The Zoom Phone API exposes these operations for one fax log, as listed in the Phone reference of the partner-built Zoom plugin for Claude (anthropics/knowledge-work-plugins):

```
GET    /phone/fax/logs/{faxLogId}                 GetFaxLogDetails
PATCH  /phone/fax/logs/{faxLogId}                 UpdateFaxLogReadStatus
DELETE /phone/fax/logs/{faxLogId}                 DeleteFaxLog
GET    /phone/fax/logs/{faxLogId}/file/{fileId}   Downloadfaxfile
```

PATCH updates the read status, GET on the same path returns the log's details, and DELETE removes the log. Downloading the fax file uses the longer path, which needs a `fileId` as well as the `faxLogId`.